The baseline run in `/claude-api build-eval`, the claude-api skill's workflow for building an eval of a Claude-powered app, executes the entire input set against the model the user cares about. Its score is the eval's baseline number. One shortcut is allowed: if the pilot, the earlier trial run of the eval, already went through all the inputs, its results serve as the baseline and no second run is needed. A pilot that covered only part of the set does not qualify.